Diagnosing a rattle in a car-repair chat app takes several back-and-forth questions, each one a separate Claude request. In the monitoring dashboard they appear as unrelated records, and the Python developer pieces sessions together by guessing from timestamps.

The Anthropic SDK's OpenTelemetry option `conversation_id` links several calls into one conversation. The SDK writes its value to `gen_ai.conversation.id`, so giving every call in a session the same ID ties their spans (trace records) together:

```python
session_client = client.with_options(
    open_telemetry={**client.open_telemetry, "conversation_id": "conv_42"}
)
```

By default there is no ID, and this option has no environment variable. The value needs care: it is exported in both content modes, `content` and also `metadata_only`, the default that leaves out prompts and responses. Personal data and secrets must stay out of it, so a label such as `conv_42` suits.